Hill-climbing, entered through `/claude-api hillclimb`, is the stage that follows eval-building. Eval-building gives a Claude-powered app a way to be measured. Hill-climbing takes that measurement as given and works to move a number on it, through repeated rounds of running the eval, reading failures and editing the codebase. The eval stays fixed while the app is what changes. The number being moved may be quality, cost or latency.